# Worked Example: A Landing Page Built in Lovable

Consider a hypothetical marketer who needs a landing page for an upcoming campaign. Her company's engineers are occupied with the existing product roadmap. Lovable's Claude Marketplace listing addresses this situation directly: it says that Lovable gives everyone in the workplace a way to build internal tools, landing pages, experiments and campaigns themselves, "without waiting for technical resources or competing with existing product priorities."

She can do the work herself because of how Lovable operates. It is a software creation platform on which full-stack apps and websites, meaning both the visible interface and the backend behind it, are built through conversation. She describes the page she wants to make, and Lovable creates it.

Suppose she also remembers a website whose look she loves. Lovable supports building from inspiration, so she screenshots that site and uploads the image. What Lovable returns is something inspired by the site, and she can tailor it to her own preferences.

The first version need not be the last. Lovable iterates with the user, acting as what the listing calls a "technical partner," so she continues the conversation and asks for changes as her idea of the page develops.

A colleague in operations who wanted an internal tool could follow the same route, describing the tool or uploading a screenshot of an app he admires and then refining the result with Lovable.